Listeners attached more than once, or removed sooner than they should be, are the causes to check when events behave randomly in a Zoom Meeting SDK Web Client View app. The link between that symptom and listener handling is drawn by the "Fast Decision Tree" of the Meeting SDK Web Client View 5-Minute Preflight Runbook, included in the Zoom plugin for Claude in Anthropic's knowledge-work-plugins repository.